**iOS Simulator support in Claude Desktop's Code tab**

iOS Simulator support arrived in the Code part of Claude Desktop with v1.24012.0 on 2026-07-21. It let Claude Code build an iOS app, launch the simulator and verify the result, all without leaving the session. The release paired this with an iOS Simulator button in the session titlebar. That button was added when the agent launched an app in the simulator, and one click on it reopened the simulator pane.